# How to promote a new teammate and add them to a workspace with the Admin API

This procedure picks up after you have invited someone to your Claude Console organization. It uses Python 3.11+ and `anthropic>=1.1.0`, where the Admin API lives under `client.beta.organization`. You need the `admin`, `owner` or `primary_owner` role, and `client` must hold an admin credential such as an `org:admin` OAuth token or an Admin API key.

**1. Preview the member list.** A loop over a list call keeps fetching until every page has arrived. Wrap it in `itertools.islice` when ten rows are enough.

```python
from itertools import islice

for user in islice(client.beta.organization.users.list(limit=100), 10):
    print(user.email, user.role)
```

**2. Look up the teammate by email.** `INVITE_EMAIL` is the address that you invited. People appear in `users.list()` only after accepting, so a pending invite yields `None`.

```python
teammate = next(iter(client.beta.organization.users.list(email=INVITE_EMAIL)), None)
```

**3. Raise the organization role, then grant a workspace role.** Here `workspace` is an existing workspace object, the partition of the organization where the team works. Guard both calls so that a pending invite skips them.

```python
if teammate:
    teammate = client.beta.organization.users.update(teammate.id, role="developer")
    client.beta.organization.workspaces.members.add(
        workspace.id, user_id=teammate.id, workspace_role="workspace_developer"
    )
```

The second call is needed because only organization admins and billing users are in every workspace implicitly. A developer has to be added with an explicit role such as `workspace_user`, `workspace_developer` or `workspace_admin`.

**4. Verify.** `workspaces.members.list(workspace.id)` shows the explicit members and omits admins and billing users.

For later changes, `members.update()` sets a different workspace role. `members.remove()` takes the person out of the workspace while they stay in the organization.